**Identifying why a Plugin upload failed**

A failed call to `POST /v1/organizations/plugins`, the Claude Enterprise endpoint that creates an organization-owned Plugin, can be one of two kinds. It may be a general HTTP error of the Claude API, which any method can return. It may instead be a failure specific to Create Plugin, for instance `skill_name_taken` with status 409. The specific code is found in the response body at `error.details.error_code`.